**The `subagent` function pattern (Claude API, Python SDK)**

`subagent` runs an isolated tool loop. It keeps only the named tools, seeds `messages` with the task, and returns text once a response has no `tool_use` blocks, giving up after `max_turns`. `HAIKU` holds a Haiku model string, `TOOLS` and `PRECEDENTS` are your tool definitions, and `exec_plus` is your tool executor.

```python
client = anthropic.Anthropic()

def subagent(task, tool_names, *, model=HAIKU, max_turns=3):
    sub_tools = [t for t in TOOLS + [PRECEDENTS] if t["name"] in tool_names]
    messages = [{"role": "user", "content": task}]
    for turn in range(1, max_turns + 1):
        r = client.messages.create(
            model=model,
            max_tokens=512,
            system="You are a claims sub-adjuster. Use the tools to gather what "
            "you need, then answer the task in one terse line.",
            tools=sub_tools,
            messages=messages,
        )
        messages.append({"role": "assistant", "content": r.content})
        calls = [b for b in r.content if b.type == "tool_use"]
        if not calls:
            text = next((b.text for b in r.content if b.type == "text"), "")
            return text.strip()
        messages.append({"role": "user", "content": [
            {"type": "tool_result", "tool_use_id": tu.id,
             "content": exec_plus(tu.name, tu.input)}
            for tu in calls
        ]})
    return "(max_turns)"
```